**Q: I believed a cached block in Claude dies five minutes after it was written, especially once its marker has moved on. So long chats lose their early turns?**

That isn't how prompt caching on the Messages API behaves. When you shift `cache_control` to the newest message, the system automatically finds the longest sequence of blocks that was cached previously and uses it. Blocks marked on an earlier turn aren't marked again, yet a request arriving within 5 minutes still reads them from the cache, and that read refreshes their lifetime.

With the default 5-minute cache, then, it is idle time that leads to eviction. One limit to know: if the conversation pushes your breakpoint 20 or more blocks past the last cache write, the earlier entry falls outside the lookback window, which calls for multiple breakpoints.